`items.traces.enabled` is a read-only Boolean in the Anthropic Terraform provider's `anthropic_beta_telemetry_destinations` data source. It says whether a telemetry destination, one of the entries in the `items` list, receives traces. A value of false does not erase anything else: a destination whose `enabled` is false keeps its other settings. The attribute sits next to `content_mode`, `endpoint_url` and `max_content_bytes` under `traces`.